CloudBees Unify is a DevSecOps platform. Its Claude marketplace listing describes it as serving three purposes: building software, releasing it and securing it. AI agents can reach the platform directly through a connector called the CloudBees Unify MCP Server, which covers feature flags, CI/CD, release orchestration and security.